**Finding Claude Tag in the Compliance API**

Claude Tag's admin settings are named after Slack in the Get effective organization settings response. Member access, labeled "Claude Tag", is the boolean `claude_in_slack_enabled`. Permission to message Claude Tag directly, labeled "Allow direct messages", is `claude_in_slack_direct_messages_enabled`. An organization may also insist that a member's Slack email sit on a verified domain before Slack can be linked to that member's Claude account in the organization. Admins know this rule as "Restrict to your verified domains", and the API calls it `claude_in_slack_verified_domain_required`.